An IT administrator at a design studio receives a ticket from a colleague who wants new colors for her coding workspace and asks whether her setup supports that. The administrator has two things to check: where she is working and which version she runs.

According to the Claude changelog entry "Theme Claude Code on desktop", theming is available in the Code tab of the Claude desktop app, and changing colors needs Claude Code 2.1.324 or later. An earlier version does not meet the requirement for color changes. If the colleague uses the Code tab and her version is 2.1.324 or newer, the administrator can tell her to open a local session there and ask Claude to make a mod, the kind of add-on that sets the tab's colors.